**Tracking retries in the Anthropic Python SDK**

Retry counts surfaced in two places in the Anthropic Python SDK during 2024. On outgoing requests, the client started to send a retry count header in version 0.35.0 (2024-10-04), and callers could override it from that same release. On the response side, version 0.33.0 (2024-08-09) had already given the raw response class a member named `retries_taken`.